**Q: We have strict subnet egress rules around our Claude Code self-hosted runners. Doesn't that already stop sessions from hitting the cloud metadata endpoint?**

No. Subnet-level egress policies don't intercept link-local metadata traffic, so the block has to be in the container itself. It's required for keeping sessions off the runner host's identity, such as its instance profile or node service account. The measures to choose from are:

- IMDSv2 with a hop limit of one
- GKE Workload Identity with metadata concealment
- An explicit deny for `169.254.169.254` in the session container's network namespace

Your wrapper script and lifecycle hooks share that container, so they lose metadata access as well. Claude Code self-hosted environments are in public beta on Team and Enterprise plans.